Thirty-nine domain-specific reference files for the Zoom REST API, such as `meetings.md` and `users.md`, fill a folder named `references/`. Three sibling folders serve other needs. For problem solving, `troubleshooting/` has `common-errors.md` and `common-issues.md`. For complete working code on meetings, user management, webhook-driven recording downloads, a webhook server and GraphQL queries, there is `examples/`. For API architecture, authentication flows and rate-limiting strategy, there is `concepts/`. Together the four make up the `rest-api/` documentation of the `build-zoom-rest-api-app` skill in the partner-built Zoom plugin, in Anthropic's knowledge-work-plugins repository.